**Q: We don't run Kubernetes. Does that rule out MCP tunnels, and what else would we need lined up?**

Kubernetes is only one option. MCP tunnels on Claude Platform (research preview) deploy to either a Kubernetes cluster or a VM that has Docker and Docker Compose. Beyond that deployment target, four more things must be ready:

- a tunnel;
- a way for your tunnel stack (cloudflared and the proxy) to authenticate to the Tunnels API;
- at least one Model Context Protocol (MCP) server running in your private network;
- the required outbound connectivity, which includes `api.anthropic.com` on 443 TCP and the tunnel edge on 7844 TCP and UDP.